A developer is building a helper for a recruiting team. A search for "candidate debrief" returns six meetings with similar names, and she is deciding whether the helper should take the top hit automatically and fetch its summary.

The Zoom plugin's tool reference (anthropics/knowledge-work-plugins) points the other way. The tool description of `get_meeting_assets`, the read-only Zoom MCP tool that retrieves a meeting's summary, recording, whiteboards, Zoom Docs and related artifacts, strongly prefers explicit user selection when a meeting is chosen from search results.

Her flow therefore runs in three steps. It calls `search_meetings`, shows the matches to the recruiter, and passes the meeting the recruiter picks as `meetingId` to `get_meeting_assets`. The wording is a strong preference stated in the tool's description.